Exporting an admin token isn't enough to make the Claude SDK or the `ant` CLI send it. If the shell still has an API key in its environment, the key is what they use, and the token in `ANTHROPIC_AUTH_TOKEN` isn't. Remove the key, and the exported token accompanies every call made from that shell, regardless of which stored sign-in is the active profile. The command that removes it, run as part of setting up the admin shell, is `unset ANTHROPIC_API_KEY`.